To connect Macs running Claude Desktop to Claude for Government, an administrator deploys one configuration profile that applies to the entire computer, known as a machine profile. It should not be installed for an individual user account, and the keys should not be split across several profiles. Each entry pairs a key with a string, for instance `<key>deploymentMode</key><string>3p</string>`. The entries belong in the managed preferences domain that the app reads on macOS, which is `com.anthropic.claudefordesktop`.